**Q: If I push the memory-off setting while people are in the middle of work in Claude Desktop on 3P, when does it kick in for sessions that are already open?**

That depends on the app version. The setting is the `mcp__memory` entry in `disabledBuiltinTools`, which turns off Claude's memory notes in Claude Desktop on third-party (3P).

In Claude Desktop 20.24353.0 or later, the entry counts even in a turn that is under way, once the app has applied it. A command or an upload that Claude had already begun is the exception.

On earlier versions that support the entry (19.9903.0 and up), a session that began before you added it follows it only the next time that session starts. Versions before 19.9903.0 leave memory on.